**Q: Where are the continue, resume and fork functions in the Claude Agent SDK? I can't find methods with those names.**

They are settings rather than separate functions. Continue, resume and fork are option fields that you set on a `query()` call. In Python they belong to `ClaudeAgentOptions`, and in TypeScript they belong to the `Options` type. You call `query()` as usual and the options decide how it relates to an earlier session, which is the saved conversation history.

Here is continue in TypeScript, set through the options object:

```typescript
query({
  prompt: "Now refactor it to use JWT",
  options: { continue: true }
})
```

The Python field for the same behavior is `continue_conversation=True` on `ClaudeAgentOptions`.